# Troubleshooting: a telemetry destination test fails on Claude Platform on AWS

**Symptom.** The beta Test a Telemetry Destination endpoint of the Claude API returns a body whose `result` has the type `failure`.

**Meaning.** This result is a `BetaTelemetryDestinationTestFailure` object, and it says that the test span was not delivered to the destination. The reason is in the result's `error` field, so read that first.

**What was attempted.** The API sent one span called `anthropic.test`, using the headers registered for the destination. It tried a single time and did not retry, so the result describes that one attempt only.

**Can a disabled destination be tested?** Yes. The endpoint accepts disabled destinations, so a destination does not have to be enabled before it is checked.

**Did the failed test damage anything?** No. The destination's `delivery_health` and `state` stay as they were, and so does its configuration.

**Running the test again.** On Claude Platform on AWS the request is signed with SigV4 and carries the session token and workspace ID as headers:

```bash
curl https://aws-external-anthropic.$AWS_REGION.api.aws/v1/organizations/telemetry_destinations/$DESTINATION_ID/test \
    -X POST \
    -H 'anthropic-version: 2026-10-21' \
    --aws-sigv4 "aws:amz:$AWS_REGION:aws-external-anthropic" \
    --user "$AWS_ACCESS_KEY_ID:$AWS_SECRET_ACCESS_KEY" \
    -H "x-amz-security-token: $AWS_SESSION_TOKEN" \
    -H "anthropic-workspace-id: $ANTHROPIC_AWS_WORKSPACE_ID"
```

Leave 10 seconds between this call and the previous test of the same destination. If the answer is status 429, the request may simply have come too soon.